**Need to halt a Managed Agents session that's mid-run on Claude Models on Google Cloud (Anthropic managed). What's the order of operations?**

Interrupt first, then clean up. Send the running session a `user.interrupt` event by itself, with no other events alongside it. Wait until the session is `idle`. From that state you can either archive the session or delete it. Changing Google Cloud IAM is no substitute for these steps: on this platform access is checked when the session is created, so taking a role away from the identity that started it leaves the session running. The interrupt is specific to sessions. If the thing that you want to stop is a deployment with scheduled runs, pause or archive the deployment.